Halfway through a database migration, Mei notices that one of her Claude Code helpers is about to rewrite a schema, and she wants its approach checked before it continues. She is using agent teams, an experimental Claude Code feature turned on with `CLAUDE_CODE_EXPERIMENTAL_AGENT_TEAMS=1`, in which a lead session coordinates teammates. Her teammates run in-process, meaning inside her main terminal.

Mei selects the running teammate in the agent panel with the arrow keys, presses Enter to view its session, and presses `Shift+Tab` to put it in plan mode. For that run, Claude Code doesn't approve the plan automatically, as it does for a teammate that was spawned in plan mode and whose permission mode hasn't changed since. The lead reviews the plan, then approves it or sends it back for revision. By default, the lead decides without asking Mei.